**Q: How do I get Claude to help me plan a memo without jumping straight to writing it?**

Say so in the prompt and ask for outlines. Claude Academy's AI Fluency for Scientists course (beta) has you describe the memo and its reader, then add:

```
Don't draft it. First ask me up to three questions about what I want to say, one at a time. Then propose two different structures, each as a short outline, and tell me what each one emphasizes.
```

Answer Claude's questions, which the course notes is easier if you speak your answers than if you type them. You should then receive two outlines. Pick the one that fits what you want to say, and tell Claude what you would change in it.